Workspace Billing, one of the roles a member can hold inside a Claude Platform workspace, has a single origin: the organization `billing` role. Members with that organization role receive Workspace Billing automatically, and nobody can assign it by hand. While a person remains a billing member, their workspace access is mostly fixed. They cannot be removed from a workspace, and their workspace role cannot be changed, with one exception: an upgrade to Workspace Admin is allowed. Any other adjustment requires changing the person's organization role first.